**What structured citation data is for**

Structured citation data is the set of references that the Claude API returns next to the answer text when citations are enabled. Applications can build interfaces on it that show users exactly where information comes from, link directly to source documents, and highlight cited text in context. The Claude Cookbook demonstrates one simple display, similar to an academic paper: text with numbered markers, as in "The answer [1] includes this fact [2]", followed by a numbered reference list giving each cited text and its document.